**Does the Shopify Customer Support by Chatway plugin have any event support, or is it purely ask-and-answer?**

It has event support through the `chatway-real-time-events` skill. That skill subscribes to Chatway MCP Events and handles the event callbacks that come in afterward. The plugin's Claude marketplace listing gives five examples of such events: new conversations, visitor messages, assignments, resolutions and human handoff requests. These are introduced with "such as", so they are examples and not necessarily the complete set. Both sides of the job belong to this one skill, namely setting up the subscription and dealing with the callbacks.